`strictKnownMarketplaces` is the marketplace allowlist in Claude Code managed settings. It decides which plugins may be installed, and that is all it does: no marketplace gets registered because it appears in this list.

```json
"strictKnownMarketplaces": [
  { "source": "github", "repo": "example-corp/approved-plugins" }
]
```

Rolling a plugin out to every machine takes two more keys in the managed file. `extraKnownMarketplaces` registers the marketplace on each machine, and `enabledPlugins` names which of its plugins to install and enable. The same two keys are needed for the plugin's hooks to keep running under `allowManagedHooksOnly`, the setting that stops hooks in user, project, and local settings from running.